If environment creation fails with a `400` error after you point a client at your own Claude Managed Agents server, check which kind of environment the request asks for. Self-hosted servers reject cloud environments. Change the client so that it creates the kind your server supports, which relies on workers that you deploy to poll it for work: a `self_hosted` environment.